`x-should-retry` is a response header, with the value `true` or `false`, that the Anthropic Rust SDK (beta) follows instead of the status code when deciding whether to retry a request. A second header, `retry-after`, governs timing: between attempts the SDK waits as long as it says. Otherwise the SDK uses a short exponential backoff.